During a cloud bill analysis in Claude Cowork, Bashir, a staff engineer, spent a few minutes explaining how his company tags resources and which cost spikes the team has already accepted. The report came out right, and he does not want to repeat that conversation next month.

A custom skill preserves the work. It saves what was done in the task, along with the rules Bashir gave, so the analysis runs with his standards from then on. After telling Claude those rules, he sends this prompt in the same task:

```
Make what we've done in this task so far into a skill called /cost-anomalies.
```

One step remains: Bashir reviews the skill, and he saves it if Claude hasn't already done so. The result is a `/cost-anomalies` skill that knows his tag scheme and accepted spikes.